Section 0 of the Claude Code Migration Kit's RULEBOOK.md template, titled "Scope and posture," defines the migration as structure-preserving. The port keeps the same architecture, the same data structures and the same file boundaries unless a rule in the rulebook says otherwise. Agents are told, "You are translating, not improving." A comment in the template addresses teams that are redesigning as they migrate: they should replace Section 0 with their ARCHITECTURE.md and delete the bakeoff from their Step 2.